**Q: Blank machine, nothing installed. What has to be there before Anthropic's Java SDK example will build?**

Two tools, as the Claude API quickstart sets it up: a JDK at version 25 or later, and one build tool, either Gradle or Maven, available on your `PATH`.

With those in place, create the project directory with a Java source directory inside it:

```bash
mkdir -p claude-quickstart/src/main/java && cd claude-quickstart
```

The project then needs two files. `QuickStart.java` holds the code that calls Claude and goes in `src/main/java/`. The build file depends on your tool: `build.gradle.kts` for Gradle or `pom.xml` for Maven. Either one declares the SDK, `com.anthropic:anthropic-java`, as a dependency, and both of the quickstart's build files target Java 25.